**My loop hangs when Claude calls `wait` and nothing is running**

*I pause on every wait call until a job completes. How does Anthropic's example Python loop for async tools on the Messages API avoid getting stuck?*

It looks at the circumstances before holding (leaving the wait call unanswered):

| Situation | Action |
| --- | --- |
| Only `wait`, no call running | Answer right away. |
| `wait` plus another tool | Answer every call right away. |
| Only `wait`, a call running | Hold until a running call finishes or the time limit passes. |

Your hang is the first row. The second row exists because holding would delay the other tool's first result. After a hold, the loop sends the answer to the wait call and the late results together in the same message.